An event-planning agent on the Claude API changes character as a project advances: new vendor tools appear, instructions shift, and harder steps need more reasoning. Each top-level edit invalidates cached prompt content, so the developer has been absorbing rewrites at every phase.

All three changes have a cache-preserving form. Move the change out of the top-level request and into a system message inside `messages[]`, after the cached prefix:

- Tools: `tool_addition` / `tool_removal` blocks, behind `mid-conversation-tool-changes-2026-07-01` or `inline-tools-2026-09-15`.
- System prompt: a `{"role": "system", "content": "..."}` message, with no beta header.
- `effort`: a system message carrying `output_config`, behind `mid-conversation-output-config-2026-07-01`.

The three are not gated together, so check each against the model in use. Claude Opus 5 supports all three. Claude Opus 4.8 supports the tool and system-prompt forms but is not listed for `effort`.